A new copywriter at a marketing agency joined the company's Claude organization but can't find the project a colleague promised to share with her before her start date. The administrator wants to know whether the share was ever made or was withdrawn.

A share addressed to someone who hasn't joined yet is a pending share, and the Claude Compliance API activity feed logs it. `pending_share_created` records a pending share of a project or skill created for an email address that is not yet an organization member. `pending_share_revoked` records such a share being revoked before the invitee joined the organization.

The administrator queries each type through `activity_types[]`:

```http
GET /v1/compliance/activities?activity_types[]=pending_share_revoked
```

He pages until `has_more` is `false`, since a page may contain fewer than `limit` activities.